**Worked example: one seller using Salesforce in Claude**

Consider a seller named Dana, whose company uses the beta of Salesforce in Claude, a plugin for Claude that was built with Salesforce.

Dana's access began with her admins. They connected Salesforce a single time on behalf of the organization and then selected the groups that would get the plugin. Dana's group was among them.

In the morning she has a customer call. The plugin brings her accounts, opportunities, and pipeline into Claude, and it does so under her existing Salesforce permissions. She asks Claude to research the account and prepare her for the call. Account research and call prep are two of the areas that the plugin's 37 skills cover.

Before an afternoon meeting she turns to two more areas, a deal review and a pipeline dashboard. Both draw on the same opportunities and pipeline, under the same permissions.

The fifth area is CRM updates, which are changes to customer relationship management records. After the call, Dana asks Claude to make two changes to an opportunity. By default, Claude asks the seller to approve each change before it is written, so each of the two changes waits for Dana's approval. Nothing she has not approved is written under that default.

Her day touched all five areas that Anthropic lists for the plugin's skills: account research, call prep, deal reviews, pipeline dashboards, and CRM updates.